# Problem and solution: counting the calls in a loop that can stop early

**Background.** With programmatic tool calling on the Claude API (code execution tool `code_execution_20260120` or later), Claude's code decides which tools to invoke. It can halt when a goal is reached (early termination), pick a tool from an earlier result (conditional tool selection), or print a small part of a large output (data filtering).

**Problem.** During a code execution call with ID `srvtoolu_xyz789`, `claude-opus-5-6` runs this Python:

```python
endpoints = ["us-east", "eu-west", "apac"]
for endpoint in endpoints:
    status = await check_health({"endpoint": endpoint})
    if status == "healthy":
        print(f"Found healthy endpoint: {endpoint}")
        break
```

The application's probe of `us-east` fails, while `eu-west` is healthy. How many tool requests does the application receive, what do they look like, and how is the failure reported?

**Solution.** The first request is a `tool_use` block with its own `toolu_...` ID:

```json
{
  "type": "tool_use",
  "id": "toolu_abc123",
  "name": "check_health",
  "input": { "endpoint": "us-east" },
  "caller": { "type": "code_execution_20260120", "tool_id": "srvtoolu_xyz789" }
}
```

The `caller` object marks it as coming from code: `type` is the code execution version and `tool_id` identifies the code execution call.

The application reports the failed probe as an error string in `content`, on a `tool_result` whose `tool_use_id` is `toolu_abc123`. The running code receives that string and can act on it. This script compares it with `"healthy"`, finds no match, and moves on.

The second request concerns `eu-west`. The answer `healthy` triggers the `print` and the `break`. The application sees two requests in total, and `apac` is never checked. This is the early termination pattern.